A plugin version's content scan can stop a Plugins API request (Claude Enterprise organizations only) in two ways that need different handling. If the scan is still running, with `content_scan` showing `processing`, waiting is enough: send the request again after it ends. That case is a `409` with the code `scan_pending`. If the scan blocks the version, the version cannot be served, and picking a different one is an available remedy. That case is a `400` with the code `scan_failed`.